A developer wondering where `mobilertc.aar` comes from can find an answer in the Zoom plugin for Claude, part of the anthropics/knowledge-work-plugins repository. According to that plugin's Android versioning reference, the file ships together with sample modules inside version 2.5.0 of the Zoom Video SDK for Android, the archive named `zoom-video-sdk-android-2.5.0.zip`.